Once a week, an operations engineer named Rui exports every note, text included, from a memory store on Amazon Bedrock. The store holds a few hundred notes, and his export script reads one response and stops, so the output never has more than 20 entries.

The cap comes from the `view` query parameter of the Claude API's beta memory endpoints on Amazon Bedrock. `view` controls whether a memory, a text document at a path inside a memory store, includes its `content` in the response. List operations default to `basic`, which leaves `content` as `null`. When a list operation uses `view=full`, it returns at most 20 items per page.

Rui's export needs the text, so it keeps `view=full` and has to read every page. His separate change check uses `basic`, where `content_size_bytes` and `content_sha256` are still set.